**I've run plenty of SaaS rollouts and like to know which switches are one-way. Among Claude Enterprise's visibility settings, what can't I undo?**

Retention is the one to be careful with. The Compliance API (the record of conversation content plus audit log events) and OpenTelemetry export (operational telemetry sent to your observability stack) amount to toggles and destinations, and you can change either whenever you like. The retention setting, which controls how long conversation content is kept, can also be moved freely, but its effects are permanent: content it has deleted does not return. One caveat on the reversible pieces is that any period before you turn the Compliance API on has no content record behind it.